**Shift handoff: a two-request trial batch is running**

At the end of my shift I submitted a small trial to the Message Batches API, Claude's asynchronous route for groups of Messages requests. This is the Python SDK script:

```python
import anthropic
from anthropic.types.message_create_params import MessageCreateParamsNonStreaming
from anthropic.types.messages.batch_create_params import Request

client = anthropic.Anthropic()

message_batch = client.messages.batches.create(
    requests=[
        Request(
            custom_id="my-first-request",
            params=MessageCreateParamsNonStreaming(
                model="claude-opus-5-6",
                max_tokens=1024,
                messages=[{"role": "user", "content": "Hello, world"}],
            ),
        ),
        Request(
            custom_id="my-second-request",
            params=MessageCreateParamsNonStreaming(
                model="claude-opus-5-6",
                max_tokens=1024,
                messages=[{"role": "user", "content": "Hi again, friend"}],
            ),
        ),
    ]
)
print(message_batch)
```

*What came back.* The printed object had an `id` beginning with `msgbatch_`, a `type` of `message_batch` and a `processing_status` of `in_progress`. Its `expires_at` fell 24 hours after `created_at`. The fields `ended_at`, `cancel_initiated_at` and `results_url` were null, which is the expected picture right after creation.

*The counters.* The `request_counts` object tallies the batch's requests by state. It read:

```json
{"processing": 2, "succeeded": 0, "errored": 0, "canceled": 0, "expired": 0}
```

*What this does not tell us.* A zero under `errored` at this moment says nothing about whether our `params` are valid. The API validates each request's `params` asynchronously and returns validation errors once processing has ended for the entire batch.

*For whoever picks this up.* The real job uses longer prompts built by a different function. Please run one of its payloads through the Messages API to verify the request shape before wrapping the rest in `Request` objects.